The variable holding the session credential is empty, and an engineer at a weather-data company cannot see why. His setup is command-line only: the `ant` CLI watches for agent jobs and runs his launcher script once per job.

This is expected behavior in a self-hosted Claude Managed Agents environment. `ant beta:worker poll --on-work` spawns the script but does not set `ANTHROPIC_WORK_SECRET`, the per-session credential that the worker inside the sandbox uses. The value arrives in the work-item JSON on the script's standard input, and `jq` extracts it.

```bash
ANTHROPIC_WORK_SECRET="$(jq -r '.secret // empty')"
export ANTHROPIC_WORK_SECRET
```

The script then passes the variable into the sandbox that serves this session and no other. It should not echo the value or write the incoming JSON to a log, since the secret is never to be logged.